To see which sessions users ran in Claude Code or Cowork and then read what those sessions contained, an integration calls Anthropic's Compliance API. Listing sessions from Claude apps and agents and fetching their transcripts take the same credential. A Claude API key (`sk-ant-api03-...`), which calls Claude models, doesn't work with the Compliance API. The credential to create is a Compliance Access Key with the `read:compliance_user_data` scope.